**Can an "allow" rule in Claude Tag actually break something? Sounds backwards.**

It can, when the channel's environment (Claude's sandbox) already allowed the host. A default allow domain entry permits only `GET`, `HEAD`, and `OPTIONS` on port 443, so adding one can get `POST` requests refused. It can also break client certificates.

Name every method or port that must keep working in the entry's match fields. This Python SDK call adds `POST` to an existing entry; a list that you send replaces the stored one, so repeat the defaults:

```python
client = anthropic.Anthropic()

domain = client.beta.organization.claude_tag.bundles.domains.update(
    "apr_01Tk7mWb4XcQ9dF2yLs8Vn3e",
    bundle_id="capp_011CZkZjLP1cWxj5EtMmdgbq",
    match={"methods": ["GET", "HEAD", "OPTIONS", "POST"]},
)
```

The Claude Tag API is in beta for Claude Enterprise organizations only.